**Incident review: a report generator on Claude Sonnet 4.6 kept paying for cache writes**

*Background.* A job sends Claude Messages API requests that share a 50,000-token briefing. It uses prompt caching, which stores a prompt prefix so that later requests can resume from it. Each report streams for about 4 minutes, and the job then spends 2 minutes formatting the output before it sends the next request.

*Finding.* Every request missed the cache. An entry lives 5 minutes by default, and that time is counted from the start of the request that writes or reads it, not from the end of the response. Four minutes of streaming left roughly 1 minute, and the 2-minute formatting step overran it.

*Why a miss matters.* When a recent query has already cached the prefix up to the breakpoint, the API uses that version and saves processing time and cost. Otherwise it processes the whole prompt and caches the prefix once the response starts.

*Cost of the 50,000-token briefing on Claude Sonnet 4.6:*

| Billing category | Rate per million tokens | Cost |
|---|---|---|
| Base input | $3 | $0.15 |
| 5-minute cache write (1.25x) | $3.75 | $0.1875 |
| 1-hour cache write (2x) | $6 | $0.30 |
| Cache hit or refresh | $0.30 | $0.015 |

The hit multiplier varies by model, so the last row must be recalculated for another model.

*Options.*

1. Send the next request as soon as the stream finishes and format in parallel. Each use of cached content refreshes the entry at no additional cost.
2. Use the 1-hour cache duration, which is available at additional cost when 5 minutes is too short.

The team chose the first option.